The run interval for the 4-hour look-back read of Security posture activities from the Compliance API Activity Feed is set by your alerts: run it as often as the SIEM (security information and event management system) needs, for example every 5 minutes. Since every run re-reads the previous 4 hours, one run overlaps the next. Deduplicating on each activity's `id` is therefore required.